**Briefing: Datadog's Code with Claude session in San Francisco**

*Speaker and subject.* Sesh Nalla, VP of Engineering, gave a session at Code with Claude in San Francisco on how Datadog built a universal machine tool for Claude Code. In it, Nalla shared how Datadog built its framework called Temper. The session was recorded.

*Adoption figures.* The published description of the session gives two numbers about AI coding at Datadog. The first is that 90% of the company's engineers adopted AI coding tools for production work over the four months before the talk. The second is that Claude Code drove two-thirds of that usage. The figures measure different things: 90% is a share of engineers, while two-thirds is a share of the usage of AI coding tools.

*The problem behind the talk.* Datadog's AI coding sessions produced reusable tools as well, and the description names three purposes for them: verification, debugging and orchestration. As the sessions grew more ambitious, those tools sprawled into what the description calls "unmaintainable one-offs." Temper is presented as Datadog's alternative to that sprawl.

*Attribution.* Both the adoption numbers and the account of tool sprawl come from the session's description on the Code with Claude site, and the four-month window is counted back from the time of the talk.